**Migration memo: taking a refusal retry from the Claude API to Google Cloud**

To: platform team
Re: fallback credit (beta, Messages API)

Our service catches refusals and retries them on a second model. It passes the refusal's `fallback_credit_token` along, so the retry is billed as if the conversation had been on that second model from the start. That mechanism is fallback credit, and it needs a beta header. Today we send `server-side-fallback-2026-07-01`, which the Claude API counts as satisfying the requirement. The older `server-side-fallback-2026-06-01` would count too.

Whether that header survives the move depends on which Google Cloud offering we pick.

*Claude Models on Google Cloud (Anthropic managed).* Our current header stays valid. This offering has the same four choices as the Claude API: `fallback-credit-2026-07-01`, `server-side-fallback-2026-07-01`, `fallback-credit-2026-06-01` and `server-side-fallback-2026-06-01`.

*Claude Models on Google Cloud (Google managed).* We cannot rely on our current header. Only `fallback-credit-2026-07-01` and `fallback-credit-2026-06-01` are listed, the same pair as on Amazon Bedrock. The token is also bound to our caller identity here, since there are no workspaces.

The picture is similar if plans change. Claude Platform on AWS and Microsoft Foundry list the `server-side-fallback-*` headers, while Amazon Bedrock and Amazon Bedrock (bedrock-runtime) do not.

Proposal: switch to `fallback-credit-2026-07-01` before migrating. It is listed on every supported platform, so the choice of offering stops affecting this setting. Both the original request and the retry must carry it. After the switch, read `usage.fallback_credit` on a retry and confirm that its status type is `redeemed`.